Six skills divide up the Microsoft Advertising (Bing Ads) work in one Claude marketplace plugin. Conversion tracking checks fall to `microsoft-uet-conversion-check`, wasted spend to `microsoft-search-terms-waste` and weekly or monthly recaps to `microsoft-results-recap`. Google Ads imports are handled by `microsoft-google-import-check`, Search campaign plans by `microsoft-campaign-build` and full account audits by `microsoft-ads-audit`. Together they make up the skill set of Microsoft Ads Skills by PaidSync.ai.